**Claude Tag's untagged replies in project and incident channels**

Claude Tag's untagged replies, sent with no @-mention, help in project channels and incident channels. In a project channel, when someone asks "what did we decide about the API?", Claude finds the decision and answers; when someone asks "how does that affect the mobile work?", Claude connects the decision to that work. In an incident channel, Claude reads the reports coming in, spots a pattern and flags it.